Setting up a Slack channel for Claude Tag and applying the request's `settings` are two separate steps, so the first can succeed while the second is refused. In that case the channel exists in Claude Tag afterward, with all of its settings unset, even though the response is an error. The beta Set Up Slack Channel endpoint reports this outcome with HTTP status 400 and an `error.details.error_code` of `slack_channel_set_up_settings_refused`.